Calls that get a result with `is_error` set to `true` while their scripts end can point to an error that isn't a stop. With async tools in Claude Managed Agents (beta), errors such as three do this. One is an Anthropic safety check ending the turn through `session.error`. Another is the thread lacking permission to run or to use its model, reported as an `exhausted` error, meaning a `session.error` with `retry_status` of type `exhausted`. The third applies to a subagent's thread: an `exhausted` error over a file, URL, document, or image that the Messages API can't accept.